`/claude-api migrate` brings up step-by-step guidance for moving an application to a newer Claude model. The guidance includes breaking changes and behavior shifts. This subcommand is part of the Messages API material in the `claude-api` skill, an open-source Agent Skill that is bundled with Claude Code. To run it, type:

```text
/claude-api migrate
```